Sometimes Claude should go quiet in just one discussion of a Slack group DM while the rest of the conversation stays as it is. This is possible in a thread that began when someone mentioned `@Claude`. Post `@Claude !mute` in that thread. Each use reaches only the thread where it is sent, because Claude Tag's `!mute` command works on one thread at a time.